**Keep disabled** is a button under **One-time sign-in codes** in **Organization settings > Capabilities** on Claude Enterprise plans. Clicking it keeps Claude from finding sign-in codes in connected apps after January 19, 2027, the date the setting turns on by default where it's available. The click has to happen before January 18. It's required even though the setting already displays as off.